A TLS certificate that doesn't match the destination's real certificate, seen inside a Claude Code cloud session, shows that the connection was terminated by the proxy enforcing the network policy and not by the destination. A host-not-allowed error likewise doesn't point to a network problem on the client side, and local CLI sessions fall outside this policy. The filtering applies to the sandboxed VM used by cloud sessions and cloud scheduled tasks, where the cloud environment's allowlist limits outbound traffic on the session's network.